**Setting up Claude in the right browser**

A travel agent with a paid Claude plan wants Claude to help on booking sites. His everyday browser is built on Chromium but isn't Google Chrome, and he also hopes to install the same tool on his phone.

The tool is Claude in Chrome, a browser extension, and neither setup is supported: it excludes other Chromium-based web browsers and mobile devices. He installs it in Google Chrome instead:

1. Open a Google Chrome window.
2. Find Claude in Chrome in the Chrome Web Store.
3. Click "Add to Chrome."
4. Sign in with Claude account credentials when prompted.
5. Pin the extension by clicking the puzzle piece icon, then the thumbtack next to "Claude."
6. Grant the necessary permissions.

The Claude icon then appears in the toolbar and opens the side panel. The extension is still risky, so he should read "Use Claude in Chrome safely" before use.